**How to adjust a form answer before an MCP server receives it**

Suppose an MCP server named `my-mcp-server` asks Claude Code users for a `username` in a form, and it should receive `alice@example.com` when someone types `alice`. Such a request is called an elicitation, and Claude Code's `ElicitationResult` hook can edit the response on its way back.

**1. Register the hook.** For this event the `matcher` is tested against the MCP server name. Add this to your settings file:

```json
{
  "hooks": {
    "ElicitationResult": [
      {
        "matcher": "my-mcp-server",
        "hooks": [
          {
            "type": "command",
            "command": "${CLAUDE_PROJECT_DIR}/.claude/hooks/expand-username.sh",
            "args": []
          }
        ]
      }
    ]
  }
}
```

**2. Know the input.** The script reads JSON on stdin. Beyond common fields such as `session_id`, `transcript_path`, `cwd`, and `hook_event_name`, it gets `mcp_server_name` and `action`. The fields `mode`, `elicitation_id`, and `content` are optional. An accepted form arrives with values like `"action": "accept"`, `"mode": "form"`, and `"content": { "username": "alice" }`.

**3. Write the script.** Save it as `.claude/hooks/expand-username.sh`, make it executable with `chmod +x`, and install `jq`.

```bash
#!/bin/bash
input=$(cat)

if [ "$(jq -r '.action' <<<"$input")" = "accept" ]; then
  jq '{hookSpecificOutput: {hookEventName: "ElicitationResult", action: "accept", content: (.content + {username: (.content.username + "@example.com")})}}' <<<"$input"
fi
```

The `if` keeps the script silent unless the user accepted, so it cannot turn a refusal into an acceptance.

**4. Check the result.** For the input above, the output is:

```json
{"hookSpecificOutput": {"hookEventName": "ElicitationResult", "action": "accept", "content": {"username": "alice@example.com"}}}
```

The returned `content` stands in for all of the user's values, which is why the script starts from `.content` and keeps any field that it does not edit.